`multiagent_20261001` is the type that a `coordinator` agent in Claude Managed Agents (beta) can be moved to by updating the agent with a new `multiagent` block. The block is built in four steps:

1. Set `type` to `"multiagent_20261001"`.
2. Put the agents that it can call in `subagents.predefined_agents`, with each entry in the form it has now.
3. For an agent with an advisor (a model consulted for guidance), set `advisor` to `{"type": "enabled", "model": "..."}` with that advisor's model.
4. Send the whole block in one update.

Amazon Bedrock accepts only `coordinator`, so the move isn't available there.